The roadmap for a car dealership's inventory chatbot adds three new Claude features this quarter. Since Anthropic approved a no-retention arrangement for the dealership's Azure subscription, the developer has been marking every roadmap item as covered without looking further. The chatbot calls Claude through Microsoft Foundry.

Legacy zero data retention (Legacy ZDR) works feature by feature, so each item needs its own check:

1. Look the feature up in Anthropic's feature eligibility table. Legacy ZDR covers the features marked eligible there.
2. Check the feature support list for Claude in Microsoft Foundry to see which of the eligible features Foundry offers.
3. Read Anthropic's list of what Legacy ZDR does not cover for exclusions.

The model matters too. Covered Models, a set of models that require 30-day data retention unless the customer qualifies for zero data retention, call for a question to the Anthropic account team even when Legacy ZDR is enabled.